**Q: I'm new to this. A colleague planning our Claude Code migration keeps saying "target," "certificate" and "promotion policy." What do those words mean?**

All three terms appear in Anthropic's guide "How to prepare for AI-driven code modernization projects," published in September 2026, where they name the first three of six steps. The target is the tech stack and behavior that the modernized code must have, so it describes the end state. The certificate is the set of conditions that changes must meet to be considered correct in that target state. The promotion policy is the path by which certified changes get into production at the rate they are produced. Put together, the target says where the code is going, the certificate says when a change counts as correct, and the promotion policy says how it ships.